**Q: We add new workspaces all the time. Do I have to update our Claude API federation rule for each one?**

Not if you set `applies_to_all_workspaces` to true. That enables the rule for every workspace in the organization, including ones created after the rule, and it also removes the need to send `workspace_id` to the beta endpoint `POST /v1/organizations/federation_rules`.

```json
"applies_to_all_workspaces": true
```

While the flag is true, `workspace_ids` is ignored at token exchange, even when the list still contains IDs, so don't read it as a restriction. Each minted token remains scoped to one workspace, and the target service account must be a member of that workspace (it is implicitly a member of the default one).